A tech lead has written a release checklist that Claude follows well on her laptop, and she keeps emailing the file to colleagues who ask for it. The checklist is a Claude Code skill, a `SKILL.md` file of instructions that Claude uses when relevant, and Claude Code has three ways to distribute skills depending on the audience.

For people working in the same repository, she makes it a project skill by committing `.claude/skills/` to version control. To package it as part of a plugin, she creates a `skills/` directory in that plugin. If the whole organization should have it, it can be deployed as a managed skill through managed settings. Her audience is the five engineers on one codebase, so she commits `.claude/skills/` and stops sending attachments.